The SDK clients for Claude Models on Google Cloud (Anthropic managed) replace the Vertex-named clients used with Claude Models on Google Cloud (Google managed). Change the code that imports and creates your client as follows:

| Language | Anthropic managed (new) | Google managed (old) |
|---|---|---|
| C# | `AnthropicGoogleCloudClient` | `AnthropicVertexClient` |
| Go | `googlecloud.NewClient()` | `vertex.WithGoogleAuth()` |
| Java | `GoogleCloudBackend` | `VertexBackend` |
| PHP | `Anthropic\GoogleCloud\Client` | `Anthropic\Vertex\Client` |
| Ruby | `Anthropic::GoogleCloudClient` | `Anthropic::VertexClient` |
| Rust | `google_cloud::Client` | `vertex::ClientBuilder` |